A medical condition that a participant already has at screening counts as baseline, so it is not reported as an adverse event. Deterioration changes that status: a worsening at any point during the study is recorded as an adverse event. Protocol writers find this rule as example text, to customize as needed, under heading 8.3.4 of the clinical trial protocol template that Anthropic's anthropics/healthcare GitHub repository includes with its clinical-trial-protocol skill.